**I've always believed that with Anthropic's Java SDK the base URL can't be set from the environment, so changing it means editing code. Is that true?**

Not since early in the 1.x line. Anthropic Java SDK 1.3.0, released on 2025-04-30, added support for setting the base URL through an environment variable. On 1.3.0 or later you can supply the URL that way. That release also made pagination robust to missing data, which is relevant if your code walks through multi-page results. A related feature arrived later: version 2.2.0 (2025-07-18) implemented per-endpoint base URL support in the client.